Kwame maintains internal tooling that runs Claude Code without a person watching. He wants his logs to show when a run makes classifier requests that count toward token usage, and he needs to know where to look.

The signal he wants is Claude Code's auto mode notice, which begins "We're changing auto mode to no longer charge for classifier requests in Claude Code" and says the session isn't eligible. It means the server's checks aren't reaching the session.

With `-p`, the notice's text appears on stderr, so he should capture that stream. In `stream-json` output, the notice is a `system` warning message, which Agent SDK applications can read from the message stream.

A missing notice isn't conclusive. After he acknowledges a notice naming a gateway, Claude Code can skip the notice's text on that machine for 24 hours.